# How to page through all RBAC Groups in a Claude Enterprise tenant

These steps use curl against List RBAC Groups, a beta organization endpoint of the Claude API. They work only for Claude Enterprise organizations, because the RBAC Groups API is limited to them.

**Step 1: send the first request.** Put the API key in the `ANTHROPIC_API_KEY` environment variable and pass it as a Bearer token in the `Authorization` header:

```bash
curl https://api.anthropic.com/v1/organizations/rbac_groups \
    -H 'anthropic-version: 2026-10-21' \
    -H "Authorization: Bearer $ANTHROPIC_API_KEY"
```

**Step 2: choose a page size.** With no query parameters, a page holds up to 20 groups, since `limit` defaults to `20`. Any number from `1` to `1000` is allowed, so `?limit=100` asks for 100 items per page.

**Step 3: check whether more results exist.** Read `has_more` in the response. This boolean says whether further results remain in the requested page direction.

**Step 4: request the following page.** When `has_more` is `true`, take the `next_page` token from the response you just received and send it as the `page` query parameter. In this command, the shell variable `NEXT_PAGE` holds that token:

```bash
curl -G https://api.anthropic.com/v1/organizations/rbac_groups \
    --data-urlencode "limit=100" \
    --data-urlencode "page=$NEXT_PAGE" \
    -H 'anthropic-version: 2026-10-21' \
    -H "Authorization: Bearer $ANTHROPIC_API_KEY"
```

**Step 5: repeat.** Go back to step 3 with each new response until `has_more` is `false`. The `page` parameter is an optional string, and the first request leaves it out because no earlier response exists to supply a token. Be ready for `next_page` to be null as well as a string.